CrowdStrike® Charlotte AI™, CrowdStrike's agentic security analyst powered by Claude, is available through the Claude Marketplace. An organization that has an existing Anthropic commitment can apply that commitment to the purchase. The listing carries a "Request to buy" option and invites buyers to contact the team to find the right path for their organization.